A 400 results when a client of Claude Managed Agents (beta) sends an event that includes the placeholder standing in for hidden advisor advice. For example, code that copies content from a received advisor message into a new outgoing event would hit this error if the advisor model redacts its results. The placeholder in question is the `redacted` block, which a client may receive but is not allowed to submit.